**Q: Finance wants Claude Code costs next to our other Google Cloud spend, and the developers keep asking what they've personally used. Can both groups get what they want?**

Both can. For finance, Google Cloud Billing exports to BigQuery can be filtered to Claude SKUs by model and token type, which puts Claude spend alongside the rest of your cloud and AI spend. Developers see their own spend directly in Claude Code, and they get usage warnings there before they hit a limit. Anthropic's October 27, 2026 article on Claude Code costs on Google Cloud lists both among its primary strategies for tracking where spend is going.